Ten models on Claude Platform support the feature that passes a refused request to a different model on the server. Three are Opus models (claude-opus-5, claude-opus-5-5, claude-opus-5-6), two are Sonnet models (claude-sonnet-5-5, claude-sonnet-5-6), three are Fable models (claude-fable-5, claude-fable-5-1, claude-fable-5-2) and two are Mythos models (claude-mythos-5-1, claude-mythos-5-2). Availability is at beta status, both on Claude Models on Google Cloud (Anthropic managed) and on the Claude API. The feature is called server-side fallback, and the beta header that goes with it is `server-side-fallback-2026-07-01`.